If a company's Google Cloud setup offers Enterprise Frontier Safeguards (EFS) for customer traffic on just Claude Fable 5, 5.1 and 5.2, and it must follow a separate set of platform setup steps to begin, it is on a particular offering. EFS here means beta support through the Messages API, with customers' safety data in a bucket the company or customer holds. That offering is Claude Models on Google Cloud (Google managed).